**For reviewing a pull request with the playground skill from claude-plugins-official, I'd use the code-map template, wouldn't I?**

No, `diff-review.md` is the one for pull requests. In the playground skill of Anthropic's claude-plugins-official repository, that template covers code review: git diffs, commits and PRs, with line-by-line commenting. The `code-map.md` template serves a different purpose, codebase architecture, which takes in component relationships, data flow and layer diagrams. A third template, `document-critique.md`, handles review of documents rather than code, presenting suggestions with an approve/reject/comment workflow. All three sit in the skill's `templates/` folder, and Claude loads the one matching the request before building the interactive HTML playground.